# Worked Example: Reshaping an On-Call Kit Fork for Payments

Suppose a payments team forks Anthropic's On-Call Kit (`anthropics/oncall-kit`), which has Claude investigate alerts and propose fixes that humans decide on. The kit's README uses a payments on-call as its own illustration, and the steps below follow it.

**1. Swap the failure classes.** The triage skill, a markdown file of instructions for investigating alerts, keeps a reference file for each failure class in `skills/triage/references/`. These files are the team's to replace.

| CI on-call | Payments on-call |
|---|---|
| `test-failures.md` | `card-declines.md` |
| `merge-queue.md` | `webhook-lag.md` |

**2. Reuse the resolution patterns.** The README says these patterns carry over beyond CI. The payments team's card-declines reference would include a "proposing a ramp-down" block, and a worked version of that pattern sits in `skills/triage/references/deploy-rollout.md`. Proposing is as far as Claude goes, since the kit does no auto-mitigation and executing a plan is a human act.

**3. Accept the drift from upstream.** By this point the fork no longer matches the original repository, which is the intended result. The kit is reference code: a fork is the forking team's own code and is expected to move further away as its playbooks grow.

**4. Keep an eye on one file.** From time to time the team compares its `CLAUDE.md` with the upstream copy. The README names that file, where the safety rules live, as the one worth diffing against upstream occasionally.